**Troubleshooting: Claude Desktop doesn't pick up Enterprise Admin Console settings**

**Applies to:** Claude Desktop 3P deployments whose configuration Anthropic hosts in the Enterprise Admin Console.

**What a working setup looks like.** Two places in Claude Desktop confirm success. The account menu at the bottom of the sidebar shows your organization's name, and **Settings > Privacy** names your inference provider, the service that handles model requests. If either is missing, check the device and the network.

**Check the app version.** Devices must run the latest Claude Desktop release on macOS, Windows, or Linux, where the app is in beta.

**Check the required hosts.** Devices need everything on the Firewall rules list for Claude Desktop 3P, plus the hosts below. They are grouped by the moment the app needs them.

At every launch and while the app runs:

```
api.anthropic.com
```

Usage analytics reports are sent to this host as well.

When a user signs in:

```
claude.ai
assets-proxy.anthropic.com
captcha.claudeusercontent.com
hcaptcha.com
*.hcaptcha.com
challenges.cloudflare.com
```

When the sign-in uses single sign-on, the list above still applies and three hosts join it:

```
api.workos.com
auth.workos.com
sso.claude.com
```

**Match the moment to the group.** A problem during sign-in points to the second and third groups. A user who is already signed in still depends on `api.anthropic.com`, so a firewall rule must not treat it as a sign-in-only host.

**Prevention.** Confirm the release and the reachability of these hosts before the first user signs in.